**Keeping a Rust Managed Agents event loop responsive**

A Claude Managed Agents session (a beta feature, reached in the Rust SDK through `client.beta()`) reports its progress as a stream of server-sent events (SSE). The client opens that stream and pulls events from it one by one:

```rust
let events = client.beta().sessions().events();
let mut stream = events.stream(&session.id).await?;
while let Some(event) = stream.try_next().await? {
    // handle messages, tool calls and approvals here
}
```

When the body of this loop runs a custom tool or waits for an approval directly, `try_next()` is not called again until that work returns. Reading stops for the duration, so the loop answers exactly one tool call at a time.

Slow work therefore belongs outside the loop body. A slow custom tool, or an approval that takes a while to arrive, should go into `tokio::spawn`, which lets the loop return to the stream while the work proceeds. Code that blocks needs `spawn_blocking` in place of `tokio::spawn`, with the same aim of keeping the loop reading.

Leaving the loop also deserves care. The `while let` above exits when the stream ends, and the `?` exits when `try_next()` fails. Both can happen while the agent's turn is still in progress, so neither shows that the turn has finished. A client that treats the end of the stream as completion can walk away from a turn that is only partly done.